In `morning-plant-pulse`, a skill of the Claude for Manufacturing plugin, class 6 is the mismatch class for a genuine one-sided record. Such a record appears only in "Checked, nothing wrong", a separate block after the Data problems table, and is never numbered or counted. The exception is a class 6 record with `contradicted_by` set: it goes in the numbered table and its count as "one-sided, contradicted by" the named record. A record's class is decided from its own type and dates, never from a part number someone recognises.